Structured outputs is a Claude Developer Platform feature. According to Anthropic, it ensures that API responses always match the JSON schemas or tool definitions the developer specifies. A JSON schema is a definition of the structure a response must take, and a tool definition is the developer's specification of a tool Claude can call. Anthropic launched the feature in November 2025 for Claude Sonnet 4.5 and Claude Opus 4.1.